An analyst in a bank's research department cannot see a skill that a colleague says was approved for sharing. The help desk technician suspects that it was released to only some teams.

The Compliance API activity feed can confirm this. In `GET /v1/compliance/activities`, the `org_library_submission_resolved` activity records the decision on a skill or plugin submitted to the organization library, and its `audience` field says who can see the published entry. The value "organization" means the whole organization. The value "groups" means only the groups listed in `installation_preference_group_ids`, so the technician checks whether the analyst belongs to one of them. A third value, "unspecified", needs care. It appears on a denial, and also on an accepted update to an existing library entry that kept that entry's audience. The `decision` field tells those two cases apart.